**Travelers' innovation skill set**

Travelers, according to Anthropic's case study "Deepening risk expertise through AI," developed the competitive advantage of an innovation skill set over the past decade. The case study calls this "hard-won know-how" and says that Travelers is now bringing all of it to the work of deploying AI broadly and strategically across its business.